**I assumed every Claude API object has an `id`, but the response from adding a workspace to a telemetry destination doesn't show one. Is the response broken? What should I use as the key in my database?**

The response is fine. A `TelemetryDestinationWorkspace` object, the entry that the Claude API returns for a workspace on a telemetry destination's workspace list, has no `id` field by design. Two fields identify it together: `telemetry_destination_id` (the `tdst_...` value) and `workspace_id` (the `wrkspc_...` value).

For your table, use that pair as a composite key. The same two values appear in the request path, `/v1/organizations/telemetry_destinations/{destination_id}/workspaces/{workspace_id}`. Note the naming difference: the path parameter is `destination_id`, while the response field is `telemetry_destination_id`.